Knowing a Claude API field by its snake_case wire name is enough to write the matching C# property. Searching `Anthropic.dll` with `strings` for a name such as `stop_reason` will not find it, so the practical method is to convert the name to PascalCase and compile. In the Anthropic C# SDK, `stop_reason` becomes `response.StopReason`, and `output_tokens` is read as `response.Usage.OutputTokens`.